**A transcript that opens but can't be read on Windows**

Security, encryption and endpoint-management tools can intercept file reads, and on Windows that can break a Claude Code resume: the session's transcript file opens without trouble, but reading it fails. What follows depends on how you resumed. Using `/resume` inside a session leaves that session running, whereas `claude --resume` and `claude -p` end with exit code 1. In v2.1.282 and later, below the command's own failure line, such as `Failed to resume session <session-id>`, Claude Code prints `Windows reported an error (EBADF) when Claude Code read this session's transcript file`.